**Multiple-choice practice: revoking credentials on a wrong Claude Enterprise MCP tunnel**

An install's tunnel ID has been corrected, and the tunnel it used by mistake (the wrong tunnel) needs cleanup. CA means certificate authority. For research preview tunnels, the answers hold only on release 3.0.0 or later.

**1. Whose CA fingerprints are printed for comparison?**
(a) The corrected install's only. (b) The corrected install's and those of the wrong tunnel's running installs. (c) The corrected install's and those of all the wrong tunnel's installs.

*Answer: c.* Stopped installs count too, and each install is addressed by its own name.

**2. One install on the wrong tunnel prints the corrected install's fingerprint. What happens to that CA there?**
(a) It is kept. (b) It is revoked.

*Answer: a.* A match keeps the CA. Without a match, an Owner revokes it on the wrong tunnel's page.

**3. Which tokens does the Owner revoke on the wrong tunnel?**
(a) Every token listed. (b) Those that the corrected install and its added hosts used there. (c) Only those that the corrected install used.

*Answer: b.* The exception is any token that one of the wrong tunnel's installs still uses, which stays.

**4. The CA that setup created was replaced because its fingerprint showed as revoked under Certificates on the correct tunnel. Which fingerprint drives the wrong-tunnel cleanup?**
(a) The replacement's. (b) The old one.

*Answer: b.* The old fingerprint is recorded when the CA is replaced, then used for both the comparison and the revocation on the wrong tunnel.